**Pre-launch checklist for a streaming Claude integration**

Work through these checks before shipping an application that streams Messages API responses.

- [ ] **The request opts in.** Creating a Message with `"stream": true` makes the API send the response incrementally as server-sent events (SSE), covering text, tool use, and thinking deltas.
- [ ] **The platform is covered.** Streaming is stable on the Claude API, Claude Platform on AWS, Amazon Bedrock, Microsoft Foundry, and Claude Models on Google Cloud, whether Anthropic managed or Google managed.
- [ ] **The Bedrock endpoint is known.** Amazon Bedrock's `bedrock-runtime` endpoint has stable streaming too, but what it streams is not plain SSE, so a plain SSE parser cannot be assumed to fit it.
- [ ] **The model ID is supported.**
  - Fable: `claude-fable-5-2`, `claude-fable-5-1`, `claude-fable-5`
  - Mythos: `claude-mythos-5-2`, `claude-mythos-5-1`, `claude-mythos-5`, `claude-mythos-preview`
  - Opus: `claude-opus-5-6`, `claude-opus-5-5`, `claude-opus-5`, `claude-opus-4-8`, `claude-opus-4-7`, `claude-opus-4-6`, `claude-opus-4-5-20251101`
  - Sonnet: `claude-sonnet-5-6`, `claude-sonnet-5-5`, `claude-sonnet-5`, `claude-sonnet-4-6`
  - Haiku: `claude-haiku-5-5`, `claude-haiku-4-5-20251001`
- [ ] **A streaming style is chosen.** Anthropic's Python and TypeScript SDKs each provide more than one way to stream. A Python service can pick a sync or an async stream, and a PHP service calls `createStream()`.
- [ ] **Raw-event code dispatches on the event type.** Every SSE event carries a name, such as `event: message_stop`, along with JSON data. The data repeats that name in its `type` field, so either place identifies the event.